**Q: My connector's tool returns a download target, the URL where Claude should fetch the file, but the download never completes in Claude Code. How do I debug it?**

Check whether your storage received a `GET`. If it didn't, check the URL's host against the file transfer requirements and confirm that Claude Code isn't in plan mode. Then compare the target with the rules for targets, and an `include` target with its own rules.

If the `GET` arrived and the download still failed, compare the status, size, digest, and `ETag` that storage sends with what Claude expects. A whole file takes status `200` and a `Range` request takes `206`, or `200` with the whole file if storage can't serve parts. A redirect or any other status fails the download.